A hobbyist building a small Rust game copied an example rule meant to keep Claude from finishing before tests are run, and he is puzzled that nothing gets blocked. The rule is `require-tests-run`, from the hookify plugin in Anthropic's claude-plugins-official repository, and it ships switched off. Its frontmatter, the YAML settings at the top of the markdown file, contains this line:

```yaml
enabled: false
```

The note at the bottom of the file explains when to change that: "This rule blocks stopping if no test commands appear in the transcript. Enable this rule only when you want strict test enforcement." Since the rule uses `action: block` on the `stop` event, he should enable it only if he wants stopping blocked whenever `npm test`, `pytest` and `cargo test` are all missing from the transcript. Hookify's README says rules can be enabled or disabled without restarting.